React Native Meeting Embed and Electron Meeting Embed are two use cases in `zoom-general`, the cross-product reference skill of the partner-built Zoom plugin in Anthropic's knowledge-work-plugins repository. The first embeds Zoom meetings into iOS/Android React Native apps and needs `zoom-meeting-sdk-react-native`. The second embeds meetings into desktop Electron apps and needs `zoom-meeting-sdk-electron`. Each of those skills is paired with `zoom-oauth`.